**New domain, needs SSO in Claude. Steps?**

If your company uses centralized management (beta on Enterprise plans), a parent organization owner or admin does this on the Domains page of the parent console at admin.claude.com:

1. Select "Add domain" and verify the domain. A verified domain can belong to only one parent organization.
2. Select the pencil icon in the **SSO sign-in at** column.
3. Select each identity provider the domain should sign in through, and clear any it should stop using.
4. Select "Save".

The change applies to sign-in as soon as you save, so check your selections first. Steps 2 to 4 also move an existing domain to a different provider. A domain left with no identity provider has no SSO sign-in.